**Can I validate the token callback's incoming JSON strictly and reject unknown keys? It serves a self-hosted Claude Managed Agents server using `oauth_exchange`.**

Don't reject them: have the callback ignore fields that it doesn't know. The server calls your assertion callback (the HTTP service that returns the signed statement it exchanges for a model gateway token) with a `POST` request and this body:

```json
{
  "version": 1,
  "purpose": "inference",
  "session": {
    "id": "sesn_011CZkZAtmR3yMPDzynEDxu7",
    "agent_id": "agent_011CYm1BLqPXpQRk5khsSXrs",
    "environment_id": "env_01595EKxaaTTGwwY3kyXdtbs"
  },
  "principal": {
    "issuer": "https://login.example.com/oauth2/default",
    "subject": "00u1a2b3c4d5e6f7g8h9"
  },
  "request_id": "req_011CSHoEeqs5C35K2UUqR7Fy"
}
```

Here `version` is 1 and `purpose` is `"inference"`. The `session` object carries `id`, `agent_id`, and `environment_id`, while `principal` carries the `issuer` and `subject` of the caller that created the session. A `request_id` completes the body.